To tell from Terraform whether an agent memory store has been archived, read `archived_at`: it is `null` for a store that hasn't been archived and otherwise holds an RFC 3339 string. Creation and last-change times come in that same format as `created_at` and `updated_at`. Alongside these three timestamps sit `id` (the `memstore_...` identifier), `name`, `description` and `metadata`. Together they make up the read-only attributes of the Anthropic Terraform provider's `anthropic_beta_memory_store` data source.